# Pairing session: the MCP server nobody remembered

Two developers are using Claude Managed Agents (beta) through the Python SDK. Their cloud environment, the sandbox configuration for sessions, has this networking block:

```python
"networking": {
    "type": "limited",
    "allowed_hosts": ["example.com"],
}
```

**Ana:** `client.beta.sessions.create` returns a 400, though the environment itself was created without complaint.

**Raj:** With `allow_mcp_servers` at `false`, that is where an MCP host problem shows up. If the agent declares an MCP server whose host is outside `allowed_hosts`, session creation fails.

**Ana:** We never set that flag.

**Raj:** Then it is `false`. A `limited` environment has `allowed_hosts` plus two booleans, `allow_mcp_servers` and `allow_package_managers`. Both default to `false`, and each extends access past the host list only when it is `true`.

**Ana:** Our main agent declares no MCP servers.

**Raj:** Can it delegate to another agent?

**Ana:** Yes, and that one uses a server at `tools.example.com`.

**Raj:** The check includes agents that the session's agent can delegate to, so that host counts.

**Ana:** But `example.com` is listed.

**Raj:** A bare hostname matches only itself. `*.example.com` would cover the subdomain, though it excludes `example.com`, so keep both entries if we want the parent and every subdomain. Leave out `https://`, ports and paths either way.

**Ana:** Our choices are adding the host or setting `allow_mcp_servers` to `True`.

**Raj:** Both clear the error. We have one server, so I would name it:

```python
"networking": {
    "type": "limited",
    "allowed_hosts": ["example.com", "tools.example.com"],
}
```